Paging through Agent Skills or their versions returns 20 items by default, and up to 1,000 if you raise `limit` (the minimum is 1), when the Claude Skills API request omits the `skills-2025-10-02` beta header. Versions are ordered newest first, reversing the beta's oldest-first order. Don't reuse page cursors across a migration, since neither shape accepts the other's. The response without the header is `{ data, next_page }`; the beta's is `{ data, has_more, next_page }`.